# Decision guide: is sensitivity label blocking enough for your Claude Office add-ins?

Sensitivity label blocking lets an organization name Microsoft Purview labels that Claude for Excel, PowerPoint, Word, and Outlook will not work with.

**Does it apply to your setup?** It is available on Enterprise plans, for members who sign in with an account in your Claude organization. If you manage the add-ins from the Enterprise Admin Console, use document access policies on the console's Office Agents page. If you connect through Amazon Bedrock, Google Cloud Vertex AI, Microsoft Foundry, an API key, or a gateway, use `access_policies`.

**Do you want to keep Claude away from files that members may open themselves?** Label blocking fits this goal. Once enabled, it restricts Claude from reaching files with the chosen labels even where the user ordinarily has access to them.

**Is your concern a slip, such as asking Claude about the wrong workbook?** Blocking suits that too, because it is meant to help prevent accidental use.

**Is your concern a person who intends to bypass the rule?** Blocking does not solve that. A deliberate workaround is beyond what it stops.

**Do you need subject lines hidden along with message content?** Blocking falls short here. When a member selects several emails in Claude for Outlook, Claude can see all of their subjects, including those of blocked emails.

**Are you thinking of retiring existing permissions once blocking is on?** Keep them. Not every file or surface is covered, so label blocking should not replace your organization's own access controls.